**The customer replies days after you left the Console**

By then the **Connect storage** dialog box is long closed. Find the customer's Enterprise Frontier Safeguards (EFS) bucket in the Claude Console and click **Finish setup** next to it. With the customer's confirmation that the setup ran, and 10 minutes allowed if the bucket is on Google Cloud Storage, you can run the check that must pass before any workspace can be given this bucket: **Test setup**.